**What the forced modes of `tool_choice` guarantee**

In the Claude API, a request can offer Claude tools and use the `tool_choice` parameter to say how they are selected. Two of its types, `tool` and `any`, remove Claude's option of answering without a tool. Both are accepted on Claude Haiku 5.5, and both draw a 400 error from Claude Opus 5.5, Claude Sonnet 5.5 and Claude Fable 5.1. Their guarantees differ.

Type `tool`, written in Python as `tool_choice={"type": "tool", "name": "print_sentiment_scores"}`, ensures that the named tool is called. The guarantee sets a minimum rather than a maximum, since other tools in the request remain available in the same turn. A Claude Cookbook run on `claude-haiku-5-5` illustrates this. Given a tweet about owning four cats and adopting two more, the model called the forced `print_sentiment_scores` tool and also called a `calculator` tool in parallel. Adding `disable_parallel_tool_use=True` inside `tool_choice` restricts such a turn to exactly one call.

Type `any`, written `tool_choice={"type": "any"}`, ensures that a tool is called without saying which one. The Cookbook's SMS assistant is built this way. It has `send_text_to_user`, which delivers a text message, and `get_customer_info`, which retrieves a customer's data from a username. With `any` set, each response either texts the user or looks up more about the customer, and Claude determines which of the two the conversation calls for.